**A connector write with no matching feed entry**

An Enterprise Admin API key sent a write to the Connectors API (Admin API, beta for Claude Enterprise), yet the Activity Feed shows nothing. One explanation is that the write changed nothing, since such writes, like reads, go unrecorded. It's also worth confirming the organization: approvals, denials, and block changes are logged in the organization of the key. Viewing the feed takes `read:compliance_activities` or `read:org_audit`, and the key appears in it as an `api_actor`.